Someone whose content was removed after a DMCA takedown, and who wants to contest that removal, needs a counter-notice under 17 U.S.C. §512(g)(3). Preparing one calls for checking that the grounds for countering exist, writing the document to the statute's elements, and stopping at a prominent warning before anything is delivered. Anthropic's claude-for-legal repository builds that sequence (predicate, draft, "loud gate") into the counter mode of the ip-legal plugin's takedown skill, which is started with this command:

```
/ip-legal:takedown --counter
```